When Claude Code refuses to start ultrareview in a Team or Enterprise organization, one documented cause is an admin setting. An Owner may have enabled the public beta that executes cloud sessions inside the organization's own network. The refusal applies for as long as that setting is on. Its name is **Allow self-hosted environments**, and it is found at claude.ai/admin-settings/cloud-environments.